**I handle onboarding and offboarding for our sales team. Am I right that the LeanData MCP can take a departing BookIt user out of all their pools?**

You're right, provided you're an admin. Managing BookIt users is one of the admin capabilities of the LeanData MCP, the Claude marketplace plugin that connects Claude to LeanData Orchestration and Scheduling. Its listing names three actions under that heading: inviting reps, changing their product access, and offboarding them from every pool. The listing also says that Claude does the reasoning while LeanData enforces your rules and permissions throughout.